After translating a huge project, a platform engineer at a robotics firm faces a slow build and a wall of errors, many of which look alike.

Jarred Sumner's handling of the compile step in Bun's Zig-to-Rust migration, described in Anthropic's July 16, 2026 article on Claude Code migrations, offers a model. An orchestrator script invoked the compiler once across the whole workspace. "Fixer agents" then ran through the error list in parallel with adversarial review, the build ran again, and the cycle repeated.

The article says reviewing the error list helps catch systemic issues. Sumner ran into thousands of Rust module errors that surfaced after fixing cyclic imports, which Zig's lazy compilation had tolerated. He fixed the loop by encoding logic to classify whether to delete a dependency, move it, or restructure the boundary.